**I've just joined a financial firm's technology group and the Claude product names all blur together for me. Which one is meant for which kind of work?**

Anthropic's May 5, 2026 article "Deploying Claude across financial services" pairs each product with a type of work at financial firms:

- Claude handles chat and research.
- Claude Cowork is for project-level work that spans files and apps.
- Claude Code serves quantitative and engineering teams.
- Claude for Microsoft 365 covers the hours spent in Excel, PowerPoint, Word, and Outlook.
- The Claude Platform and Claude Managed Agents are for building and deploying custom applications and agents.

Anthropic said most firms were running more than one of these products.